**Where existing agent sessions can be managed**

Teams on Amazon Bedrock, Claude Platform on AWS, Claude Models on Google Cloud (Anthropic managed) or the Claude API can look up an agent session, list sessions, change one, archive it or delete it. All four platforms offer this capability as a beta. In Claude Managed Agents, the five actions are called session operations, and the beta header that goes with them is `managed-agents-2026-04-01`.